**The measurement channel of a preserved-thinking migration**

The measurement channel of a preserved-thinking migration is the set of captured request bodies, the exact JSON that an application sends to the Claude API. The migration finds and fixes edits to earlier turns that invalidate `thinking` blocks on models such as Claude Mythos 5.2, and everything after capture is measured through those bodies. An application that cannot yet record them gets that capability first: adding capture is the opening diff of the workflow.